Pendo reported a 90%+ success rate for its Claude-powered agent on evaluation sets reviewed by product managers (PMs). Instead of running synthetic benchmarks, Pendo has actual PMs go through the results line by line and say yes or no. Chief AI Officer Zain Lakhani called this a much harder bar than a benchmark score, because these are the same people who would reject the output in production. He also said that even the naysayer PMs could not tell whether a human or the agent had done the work.